# Questions and answers on Agent Skills: cost, contents and portability

**What does an unused skill cost an agent?**
An Agent Skill is a folder of procedural knowledge and scripts that loads on demand. Anthropic puts its context cost at about 100 tokens until it is triggered, with the caveat that triggering depends on a well-written description. MCP servers, which connect an agent to external tools and data, load when the agent calls them, vary in context cost, and offer access rather than know-how.

**Is there an example of on-demand loading?**
Anthropic's frontend design skill holds guidance on typography, color theory and animation. Through progressive disclosure, in which full instructions are read only when needed, it loads only when web interfaces are being built.

**Can a skill contain code?**
Yes. "Building agents with Agent Skills" (January 22, 2026) includes this script, which takes one `<pptx>` argument and iterates over the slides:

```python
# anthropic/brand_styling/apply_template.py
import sys
from pptx import Presentation

if len(sys.argv) != 2:
    print("USAGE: apply_template.py <pptx>")
    sys.exit(1)

prs = Presentation(sys.argv[1])
for slide in prs.slides:
    ...
```

The companion file `slide-decks.md` specifies background `#141413` with an oat foreground for intro/outro slides, and background `#da7857` with foreground `#141413` for section slides. It then directs the agent to `./apply_template.py` to update a pptx file in place.

**Do skills work only with Claude?**
No. Anthropic released Agent Skills as an open standard in December 2025. On October 22, 2026, it donated the standard to the Agentic AI Foundation under the Linux Foundation, where MCP also sits. Anthropic's position is that skills, like MCP, should be portable across tools and platforms, so the same skill works in Claude or on other AI platforms.